**Annotated flow: a reviewer approves a fix while the agent keeps working**

A support team lets a person check what their agent has remembered. The agent runs on Claude Managed Agents and writes to a memory store (public beta, `agent-memory-2026-07-22`) with its file tools during sessions. The review page is ordinary application code that reaches the same store through `client.beta.memory_stores.memories` in the Python SDK. Review workflows and correcting bad memories are two of the jobs that these host-side calls exist for, and out-of-band seeding is the third.

**Showing the memory.** The page loads one memory by its `mem_...` ID:

```python
mem = client.beta.memory_stores.memories.retrieve(memory_id, memory_store_id=store.id)
print(mem.content)
```

The text is present although no `view` was given, since `retrieve` uses `view="full"` by default. The application keeps `mem`, including its `content_sha256` hash, while the reviewer types.

**Saving the fix.** Minutes may pass, and the agent may edit the file in that time. The write therefore carries the hash from the read as a precondition:

```python
client.beta.memory_stores.memories.update(
    mem.id,
    memory_store_id=store.id,
    content="CORRECTED: Always use 2-space indentation.",
    precondition={"type": "content_sha256", "content_sha256": mem.content_sha256},
)
```

**When the save is refused.** A `409` with `memory_precondition_failed_error` says that the supplied hash does not match the memory as it now stands. The application calls `retrieve` again, shows the reviewer the current text, and retries the update with the hash from that fresh read. The new read supplies the state that the retry is checked against.